One file or many files: that difference lines up with the async syntax in Anthropic's TypeScript examples for the Files API, which stores uploads for Messages API requests. A call that targets a single ID (reading its metadata, removing it, fetching its content) gets a plain `await`, and those calls are `retrieveMetadata`, `delete` and `download`. Going through the stored collection gets a `for await...of` loop over `client.files.list()`. The two styles can nest:

```typescript
for await (const f of client.files.list()) {
  const meta = await client.files.retrieveMetadata(f.id);
  console.log(meta.filename);
}
```

SDK 0.119.0 or later is required.